**Design note: one refusal fallback chain for several Claude deployments**

*Goal.* Our service calls Claude models on more than one platform, and we want a single client-side way to handle refusals, the responses in which a model declines a request.

*Mechanism.* Each deployment is configured with an ordered list of model IDs. Our code detects a refusal and passes the unchanged request down the list until some model answers. The initial chain is `claude-haiku-5-5`, then `claude-sonnet-5-5`.

*Model support.* Retrying on another model in application code is supported across four other families besides Haiku, whose supported entry is `claude-haiku-5-5`. The Sonnet models are `claude-sonnet-5-5` and `claude-sonnet-5-6`. For Opus, the list holds `claude-opus-5`, `claude-opus-5-5` and `claude-opus-5-6`. Mythos contributes `claude-mythos-5`, `claude-mythos-5-1` and `claude-mythos-5-2`, and Fable contributes `claude-fable-5`, `claude-fable-5-1` and `claude-fable-5-2`.

*Platform support.* The pattern has stable status everywhere we might deploy:

| Platform | Status |
|---|---|
| Claude API | Stable |
| Microsoft Foundry | Stable |
| Claude Platform on AWS | Stable |
| Amazon Bedrock | Stable |
| Amazon Bedrock (bedrock-runtime) | Stable |
| Claude Models on Google Cloud (Google managed) | Stable |
| Claude Models on Google Cloud (Anthropic managed) | Stable |

*Constraints.* Whoever adds a model to a chain must confirm that the request's settings suit it, because each model that receives a retry applies its normal validation. The application also needs its own user-facing message for the case where the whole chain declines, since the last refusal is then the final result.